Amira Learning planned, at the time of Anthropic's case study, to continue enhancing its Amira reading technology with Claude's capabilities. The particular plan was to train the large language model (LLM) to exercise more Science of Reading expertise. Chief AI Scientist Ran Liu said, "Developing a Claude model with deep science of reading expertise would be transformative," and noted that this could significantly enhance multiple aspects of the product.